**The text beside a prompt in the `/` list**

Typing `/` in Claude Code opens a list of commands, and a prompt from an MCP server (a saved message) has explanatory text next to it. A room-booking prompt might read "Book the team meeting. Give the day as a date like 2027-03-01." That text is the prompt's description. For a server written with the MCP Python SDK, it comes from the triple-quoted text inside the function marked `@mcp.prompt()`, which is the function's docstring.